Deshawn is wiring participant video into a Windows app for a book club and has reached the point where he must say how large a picture to request. He is unsure what sizes exist.

The Zoom plugin's Windows Video SDK page lists the Zoom Video SDK's resolution options. `ZoomVideoSDKResolution_90P` is 160x90, `ZoomVideoSDKResolution_180P` is 320x180, `ZoomVideoSDKResolution_360P` is 640x360, `ZoomVideoSDKResolution_720P` is 1280x720 and `ZoomVideoSDKResolution_1080P` is 1920x1080. A sixth value, `ZoomVideoSDKResolution_Auto`, lets the SDK choose, and the page marks it as recommended.

Deshawn can follow that recommendation by passing it as the third argument of `subscribeWithView`, the call that has the SDK render into his window handle:

```cpp
canvas->subscribeWithView(hwnd,
    ZoomVideoSDKVideoAspect_PanAndScan,
    ZoomVideoSDKResolution_Auto);
```